Seven tools appear on the Claude marketplace page for one legal research plugin. Two have names beginning with "discover" (`discover_countries` and `discover_sources`), two begin with "get" (`get_document` and `get_filters`), and the remaining three are `search`, `resolve_reference` and `report_source_issue`. Together they make up the tool set of the Legal Data Hunter MCP server.